**Decision guide: names, licenses and third-party material in an anthropics/claude-code-playground entry**

These questions come from `_template/PREFLIGHT.md`, the full pre-flight checklist that contributors to the GitHub repository anthropics/claude-code-playground complete for every entry before opening a pull request; the pull request template holds only a short form. If an item is anything short of a clear yes, the instruction is to stop and ask.

**Does the entry's name or folder name include a trademark?** Rename it. Neither name may contain an Anthropic trademark such as "Claude", nor any third-party trademark or product name. Fixed parent directories are not counted, so `claude-code/` and the model folder under `launch-demos/` cause no problem.

**Does the entry have runtime or build dependencies?** List every one in the Dependencies table of the entry's README. If there are none, the table says "None".

**Is every license in that table permissive?** MIT, Apache-2.0, BSD, ISC or similar licenses pass. A GPL, AGPL, non-commercial, custom-terms or unclear license has to be flagged in the pull request so that it gets reviewed.

**Does the entry use another party's name, logo, asset, dataset or trademark?** That is allowed only with permission or in a clearly nominative way.

**Does the entry name a third-party product?** Each such product needs its own line in the README's Third-party notices section.

**Where did the assets come from?** They must belong to the repository's owners or be openly licensed, and they carry attribution wherever attribution is required.